Effort, set through `output_config.effort` in the Messages API, governs how much Claude Sonnet 5.6 thinks, and it replaces the thinking budgets (`budget_tokens`) that this model rejects. No fixed mapping ties a budget number to an effort level, so the right one is found by experiment. Run two or three levels against the workload, beginning with `medium`, as in this Python SDK call:

```python
client.messages.create(
    model="claude-sonnet-5-6",
    max_tokens=16000,
    thinking={"type": "adaptive"},
    output_config={"effort": "medium"},
    messages=[{"role": "user", "content": "..."}],
)
```